A college career adviser, Mr. Okafor, hears the same question from students all week: how is AI being used in the job I want? He has been answering from headlines and anecdotes.

The Anthropic Economic Index gives him something firmer. It shows AI adoption patterns across hundreds of occupations. It reveals whether people in a role use AI to augment their work, meaning they collaborate with AI as a thinking partner, or to automate tasks, meaning they delegate routine work entirely.

Its job explorer is the tool for investigating a specific occupation. Mr. Okafor can have a student look up each target role there and note which pattern appears. The student can then ask Claude to help identify which skills will matter most as AI transforms that field, and fold the answer into a career plan.